The `tools` field of `ServerCapabilities`, the Model Context Protocol (MCP) 2026-07-28 type describing what a server may support, is present if the server offers any tools to call. An empty object gives minimum baseline support. The optional boolean `listChanged` states whether the server supports notifications for changes to the tool list.

Baseline:

```json
{ "tools": {} }
```

With list change notifications:

```json
{ "tools": { "listChanged": true } }
```